# How to deploy a fixed MCP server set to Claude Code

The `managed-mcp.json` file lets an administrator define the MCP servers that every Claude Code user gets.

**1. Write the file.** It follows the format of a project `.mcp.json` file, with each server as a named entry under `mcpServers`:

```json
{
  "mcpServers": {
    "github": {
      "type": "http",
      "url": "https://api.githubcopilot.com/mcp/"
    },
    "sentry": {
      "type": "http",
      "url": "https://mcp.sentry.dev/mcp"
    }
  }
}
```

**2. Put it where Claude Code looks.**

| Platform | Path |
| :- | :- |
| macOS | `/Library/Application Support/ClaudeCode/managed-mcp.json` |
| Linux and WSL | `/etc/claude-code/managed-mcp.json` |
| Windows | `C:\Program Files\ClaudeCode\managed-mcp.json` |

**3. Deliver it with administrator privileges.** Any process able to write to a system path as an administrator will do. For many machines, the usual route is device management tooling: Jamf or a configuration profile for macOS, Group Policy or Intune for Windows, and your preferred fleet management tool for Linux.

**4. Expect the change at each user's next launch.** From then on, the servers defined in `.mcp.json`, in `~/.claude.json` and in plugins are unusable, and the `--mcp-config` CLI flag can't add servers. The claude.ai connectors that Claude Code fetches itself are suppressed too, unless you allow them alongside the managed set.

**5. Handle mods separately.** When a mod adds tools, Claude Code creates an MCP server for them, and that server can still load with `managed-mcp.json` in place. Blocking the tools that your users' mods add requires stopping user-installed mods from loading.